# Architecture Patterns for Zoom Chatbots

Three architecture patterns appear in `build-zoom-team-chat-app`, the Zoom Team Chat skill of the partner-built Zoom plugin in the anthropics/knowledge-work-plugins repository. Each is written as a short sequence of stages.

**The chatbot lifecycle.** The most general pattern has four stages: User Action → Webhook → Process → Response. A user does something, a webhook carries that event to the bot, the bot processes it, and a response goes back.

**The LLM integration pattern.** When a large language model (LLM) supplies the reply, the skill gives the flow as User Input → Chatbot receives → Call LLM → Send response. It also has four stages, and the call to the LLM occupies the third position, where the general lifecycle has processing.

**The approval workflow pattern.** This is the longest of the three, with five stages: Request → Send card with buttons → User clicks → Update status → Notify. A request leads to a message card carrying buttons, and the user's click is followed by a status update and a notification.

Alongside the patterns, the skill indexes four advanced integration examples:

1. LLM Integration (`examples/llm-integration.md`) covers integrating Claude/GPT.
2. Scheduled Alerts (`examples/scheduled-alerts.md`) combines cron with incoming webhooks.
3. Database Integration (`examples/database-integration.md`) stores conversation state.
4. Multi-Step Workflows (`examples/multi-step-workflows.md`) handles complex user interactions.

The first of these shares its subject with the LLM integration pattern, so a developer building an LLM-powered Zoom assistant can read the pattern for the overall flow and then turn to that example.